**Design note: a people roster built on the Claude Admin API**

*Goal.* A Python job prints the organization's name, its members and its invites. It uses the Admin API, the interface for managing an organization from code, through the SDK's `client.organization` namespace.

*Heading line.* With an Admin API key placed in `ANTHROPIC_API_KEY`, the default client needs no arguments. Calling `client.organization.retrieve()` gives back the organization, and the job prints its `id` and `name` so that a reader knows which organization the roster describes.

*Members.* The method `client.organization.users.list` supplies them. The job prints three attributes of each user: `id`, `email` and `role`.

*Invites.* The method `client.organization.invites.list` returns more than outstanding invitations. Pending, accepted and expired ones all appear, so the job prints `status` beside each address.

*Pagination.* No paging code is needed. Iterating over either list makes the Python SDK fetch more pages as required, which means `limit=10` sets a page size of ten and puts no ceiling on the number of rows.

```python
import anthropic

client = anthropic.Anthropic()

organization = client.organization.retrieve()
print(f"{organization.name} ({organization.id})")

for user in client.organization.users.list(limit=10):
    print(f"{user.id}: {user.email} ({user.role})")

for invite in client.organization.invites.list(limit=10):
    print(f"{invite.id}: {invite.email} ({invite.status})")
```

*Out of scope.* The job only reports. An administrator who spots an unwanted invite in the output takes its ID and deletes it separately with `client.organization.invites.delete("invite_...")`.